A study monitor visiting a site finds a blood pressure reading scrawled on paper that does not match the number typed into the computer. What should the protocol have said about this? The example text for Section 10.1.9.1 of the NIH/FDA Phase 2 and 3 protocol template, included with the clinical-trial-protocol skill in Anthropic's anthropics/healthcare repository, covers both halves. All source documents should be completed in a neat, legible manner so that data are interpreted accurately. Hardcopies of study visit worksheets are provided as source document worksheets for recording data on each enrolled participant. Data in the electronic case report form (eCRF) that derive from source documents should be consistent with what those documents record. The wording is a guide that protocol authors customize as needed.